**How to find, follow or propose an MCP working group or interest group**

Working groups and interest groups of the Model Context Protocol (MCP) project coordinate on the MCP Contributor Discord at discord.gg/modelcontextprotocol. These steps take you from looking for a group to proposing one.

**1. Read the channel list.** A channel's name tells you what it is for:

| Name | Purpose |
| - | - |
| `#general` | Project-wide discussion |
| `#<name>-wg` | One working group |
| `#<name>-ig` | One interest group |
| `#<lang>-sdk-dev` | One SDK |
| `#inspector-dev` and similar | Another MCP project |

To locate a group, look for the `-wg` or `-ig` suffix.

**2. Check when it meets.** The meeting calendar at meet.modelcontextprotocol.io lists the project's open group meetings and maintainer meetings.

**3. Catch up on past meetings.** Agendas and notes are kept in GitHub Discussions of the modelcontextprotocol/modelcontextprotocol repository, in the Meeting Notes categories. Announcements appear in Discussions too.

**4. Raise your idea on Discord.** Only people with write access to modelcontextprotocol/modelcontextprotocol can open a discussion there. Ideas, feature requests and questions start on Discord, so a group's channel is the place for a topic within its area.

**5. Propose a group if none fits.** A proposal for a new working group or interest group goes in `#wg-ig-group-creation`. The same channel handles both kinds of group.